**`order_by` on Get Skill Usage**

`order_by` chooses the sort field for the Claude API's Get Skill Usage endpoint (Claude Enterprise plan, `read:analytics` scope). It accepts `skill_name` (the default), `attributed_list_price`, `distinct_user_count`, `estimated_overage_spend` or `invocation_count`, and an unsupported value returns 400. Sending `order_by`, or sending the direction parameter `order` without `order_by`, also returns 400 if the request has `group_by[]` or a filter on `product`, `rbac_group_id` or `user_id`.

```http
GET /v1/organizations/analytics/skills?date=2026-03-02&order_by=invocation_count
```